**Python: `auto` still lets Claude skip my tool. What forces a single call?**

I'm on `claude-opus-5` with the Anthropic Python SDK and need a tool call, and only one, from each request.

**Answer:** Switch the `tool_choice` type to `any` and keep parallel calls disabled:

```python
client = Anthropic()

response = client.messages.create(
    model="claude-opus-5",
    max_tokens=1024,
    tools=[
        {
            "name": "get_weather",
            "description": "Get the current weather in a given location",
            "input_schema": {
                "type": "object",
                "properties": {"location": {"type": "string"}},
                "required": ["location"],
            },
        }
    ],
    tool_choice={"type": "any", "disable_parallel_tool_use": True},
    messages=[{"role": "user", "content": "What is the weather in Paris and London?"}],
)
print(response.content)
```

Claude then calls exactly one tool. The request is valid because Claude Opus 5 supports forced tool use. Be careful when swapping the model ID: a model without forced tool use returns a 400 error for the `any` type, and there you'd use `auto` with the same flag to get at most one call.